# Reviewer's Checklist: An Outline for Your Own Witness

An attorney reviewing a draft from the deposition-prep skill (claude-for-legal, litigation-legal plugin, published by Anthropic) can test it against the skill's own instructions. This checklist assumes a friendly witness, meaning your own.

**Topic structure**
- Topics are organized around the case theory as background, good facts, bad facts, impeachment and the pivot fact.
- Background comes first, so that uncontroversial facts are locked in before the witness becomes defensive.
- Background covers role, tenure, responsibilities, reporting structure and how the witness interacted with the key players.

**Question form**
- The style is direct examination, with open questions that let the witness tell the story.
- Closed leading questions deserve scrutiny. The skill says that with your own witness they are usually improper and undercut credibility with the factfinder.
- The sequence on the pivot fact, the fact the case turns on, uses controlled open questions. Tight closed leading questions are the form for an adverse witness, and a mixed form suits a neutral one. The skill treats this sequence as the most carefully constructed part of the outline.

**Citation tags**
- Each rule reference, case cite and authority shows where it came from.
- Citations from a legal research connector read `[Westlaw]`, `[CourtListener]`, `[Trellis]`, `[Descrybe]` or the MCP tool name.
- Web results read `[web search — verify]`, and citations recalled from training data read `[model knowledge — verify]`.
- Citations supplied by the partner or senior associate read `[user provided]`.
- Bates and production-number citations keep their native source.
- Anything tagged `verify` is checked before the deposition, because the skill assigns it higher fabrication risk.
- No tag has been stripped or collapsed.